"It can navigate the nuanced business logic of each company's support processes, while catching potential errors before they happen." This assessment of Claude came with a second claim, that the model is uniquely skilled at understanding intricate, multi-step processes and following them with high accuracy. Both statements are from Ashwin Sreenivas, CTO of the customer support platform Decagon, as quoted in Anthropic's case study on his company.